A travel startup's assistant handles flight lookups, hotel policy questions and itinerary writing. Lena, its product engineer, gave a single Claude prompt responsibility for all three jobs. The itineraries come out flat, and the code that decides which data source to consult is tangled.

A routing workflow addresses both complaints. In this pattern, a request is categorized and then forwarded to one specialized pipeline. The first benefit is better output quality, because each category gets prompts designed for that specific use case. The itinerary category can have a prompt devoted to itinerary writing alone. The second benefit is specialized tools: different categories can use different APIs, databases or processing steps. Lena's flight category can call her flight API, the policy category can query her hotel database, and the itinerary category can have processing steps of its own.